**Our admin controls plugins and Operations hasn't shown up for me. Am I stuck waiting before I can do a vendor risk review?**

No, you can start now. The Operations plugin is optional for a vendor risk review in Claude Cowork. It supplies skills such as `/risk-assessment` as a starting point, but when an admin manages plugins and this one isn't available yet, you simply skip that step. Give Claude access to a folder holding the vendor's documents and your risk framework, then send the review prompt, which works without the plugin:

```
Score this vendor's SOC 2, security questionnaire, DPA, and MSA against our risk framework. Write the review memo with a clear go or no-go and the required mitigations with owners. Cite the source document and section for every finding.
```